**Q: Which Claude model IDs can I reach through Apple's Foundation Models framework? Only the newest ones?**

Earlier generations are covered as well. Claude for Foundation Models, the Swift package in beta on the Claude API, supports twenty models:

- Fable: `claude-fable-5-2`, `claude-fable-5-1`, `claude-fable-5`
- Mythos: `claude-mythos-5-2`, `claude-mythos-5-1`, `claude-mythos-5`, `claude-mythos-preview`
- Opus: `claude-opus-5-6`, `claude-opus-5-5`, `claude-opus-5`, `claude-opus-4-8`, `claude-opus-4-7`, `claude-opus-4-6`, `claude-opus-4-5-20251101`
- Sonnet: `claude-sonnet-5-6`, `claude-sonnet-5-5`, `claude-sonnet-5`, `claude-sonnet-4-6`
- Haiku: `claude-haiku-5-5`, `claude-haiku-4-5-20251001`

Two of the IDs end in a date suffix, `claude-opus-4-5-20251101` and `claude-haiku-4-5-20251001`. In Swift code you name a model with a `ClaudeModel` value, either a compiled-in constant or one constructed with explicit capabilities.